**Claude Code showed "Raised this conversation's auto-compact window". Should I just force it back down with a smaller number?**

No. A smaller window can refill right after each compaction, so use fewer tools or shorter instruction files instead.

The auto-compact window is how full the context can get before Claude Code compacts the conversation. On a current native 1M model (the Fable models, Sonnet 5 and later, Haiku 5.5, or Opus 4.7 and later), it defaults to 400K. When you send more than about 180K tokens of system prompt, tools, and instruction files with each request, Claude Code raises the window above 400K for that conversation. In a terminal session, run `/autocompact` to see the raised size.